**Reading a Programmatic Tool Calling response in the Claude API**

Programmatic Tool Calling (PTC) lets Claude write code that invokes tools from inside the code execution environment, so each tool invocation does not need its own round trip through the model. One result is that a single Claude API response can contain several kinds of content block. A trace in the Claude Cookbook's team expense example, published November 24, 2025 and run on `claude-sonnet-4-6`, shows such a response. It had six blocks and ended with the stop reason `tool_use`.

The first block was a Code Execution Result, which is how the output of a script Claude ran earlier comes back. It reported the status as "Success (exit 0)" and carried the script's stdout, which began with "Found 8 engineering team members".

A Text block came second. In it Claude announced that it would check three employees for custom budget exceptions.

The third block was a Server Tool Use block holding a new Python script written by Claude. Its ID was `srvtoolu_015GTpFmCbd2JPAQLAioB4Qb`, and its caller was listed as "direct".

Tool Use blocks for `get_custom_budget` followed, requested by that new script. These had IDs beginning with `toolu_`, such as `toolu_01EaaJ3SikeniibPsEdAqXo8`, and the caller "code execution environment". The ID prefix and the caller therefore separate the code Claude wrote from the tool calls that the code made.

The trace also recorded token usage. Although eight programmatic `get_expenses` calls had just run, this response counted 4,751 input tokens and 679 output tokens, for a total of 5,430.